**The `model` setting in Claude Code**

`model` sets which model is active when a Claude Code session starts. It is an initial selection and does not enforce anything. Users can still open `/model` and pick Default, which resolves to the system's runtime default whatever `model` contains. That changes only when another key applies to Default: `enforceAvailableModels`, which extends the allowlist to it, or the version-blocking keys `deniedModels` and `availableModelsMatch`.